**Model picker in Claude Desktop (Claude for Government)**

The model picker in Claude Desktop, where a member chooses which model to use, was changed in Claude for Government release 2026.09.22.1. After that change, the picker stopped listing any model that needs a newer version of the app than the one installed. Such a model stays out of the list until Claude Desktop is updated.